**Keeping the system prompt clean with Agent Skills**

An agent developer may prefer not to add a list of Agent Skills to the system prompt. If the agent already registers a dedicated tool for activating skills, the list can travel with that tool instead, so the model learns which skills exist in the same place where it loads them. To do this, the developer writes the skill catalog (each skill's name and description) into the activation tool's description. Known as tool description embedding, it is the cleaner option when a dedicated activation tool exists, though system prompt placement also works.